Which CLAUDE.md guideline files count when a changed file is checked for compliance depends on where they sit. Only those sharing a file path with the changed file or with its parent directories are to be considered, so a CLAUDE.md elsewhere in the repository is left out of that file's evaluation. The rule is given to the two sonnet compliance agents launched by `/code-review` in Anthropic's code-review plugin (anthropics/claude-plugins-official).